**Claude API authentication failure in a GitLab pipeline**

An authentication error in a Claude Code job is diagnosed according to the provider that the job uses. For a pipeline that calls the Claude API through the beta Claude Code GitLab CI/CD integration, the suspect is the API key, which may be invalid or expired. Go to **Settings** → **CI/CD** → **Variables** in GitLab and confirm that the value saved as `ANTHROPIC_API_KEY` is a valid, unexpired key.